Where should the team's method for reading supplier PDFs go? A developer on a bakery chain's purchasing tool, running `claude-sonnet-5`, keeps it as a snippet pasted into each new conversation.

It belongs in the body of an Agent Skill's `SKILL.md`, the main instruction file in a Skill directory. That body is meant for procedural knowledge: workflows, best practices and guidance. A PDF-processing Skill can open with a "Quick start" heading that shows Claude a Python extraction recipe:

````markdown
# PDF Processing

## Quick start

Use pdfplumber to extract text from PDFs:

```python
import pdfplumber

with pdfplumber.open("document.pdf") as pdf:
    text = pdf.pages[0].extract_text()
```
````

This text loads when a request matches the Skill's description, so it no longer needs repeating across conversations. Custom Skills can be created in Claude Code, uploaded through the Skills API, or added in claude.ai settings.